An operations analyst at an advisory firm keeps an inventory of every add-on that staff connect to Claude, recording for each one the tools it exposes. A partner had asked to add a relationship intelligence plugin, and the analyst needed to fill in the tools column for it.

The plugin was Introhive, and its page in the Claude marketplace has a short Tools list. The Introhive MCP Server's listing shows one tool, named `ask_introhive`. The analyst entered that single identifier exactly as written, lowercase with an underscore. The tasks that Introhive's description mentions, such as identifying who knows a key prospect or generating meeting briefs, do not appear as separate tool names in the listing, so the inventory row for Introhive holds just one entry:

```
ask_introhive
```